Deleting an old reminder from `messages` edits the conversation history. On models with preserved thinking, that edit makes every later thinking block fail the prefix check, and the Claude Messages API request can get a 400 error. Resending the reminder verbatim avoids this: those blocks stay valid, and the prompt cache keeps matching because nothing earlier changed. Turn-scoped system messages (`clear_at: "next_user_message"`, beta header `mid-conversation-system-clear-at-2026-08-21`) make that cheap, since a cleared one costs no input tokens.